Merchkit, a product catalog plugin in the Claude marketplace, states in its listing who it is meant for: ecommerce teams at brands, distributors or retailers. The listing gives a catalog size as well, from 500 to 5M SKUs, and it describes those SKUs as managed across marketplaces, retail partners and AI shopping surfaces.